**Claude's battlecard looks great. Safe to send straight to the whole sales team?**

Check the specifics first. Claude excels at spotting patterns in deal notes and synthesizing information across competitors, but three kinds of detail should always be double-checked before a battlecard is shared: specific competitor pricing, feature launch dates and customer names.

To make that review easy, instruct Claude to include citations and reference links, for example by adding a line to your prompt:

```
Include citations and reference links.
```

With the links in place, you can follow each price, date or customer name back to where it came from and confirm it before the card reaches your reps.